**The two values of `source_type`**

`source_type` is the discriminator field on group records from List Compliance Groups in the Claude Compliance API. A value of `scim` marks a group synced from an external identity provider through SCIM (System for Cross-domain Identity Management). A value of `direct` marks a group that someone created manually through claude.ai. In this excerpt from a record, the Engineering group came from an identity provider:

```json
{
  "id": "rbac_group_01P9qRsTuVwXyZa2BcDeFgHjK",
  "name": "Engineering",
  "source_type": "scim"
}
```